# Worked example: porting a one-shot prompt from `unstable_v2_prompt()` to `query()`

A small TypeScript script asks Claude one question and prints the answer. It was written for TypeScript Agent SDK 0.2.x with the V2 API, where `unstable_v2_prompt()` served simple single-turn queries that have no session to maintain:

```typescript
import { unstable_v2_prompt } from "@anthropic-ai/claude-agent-sdk";

const result = await unstable_v2_prompt("What is 2 + 2?", {
  model: "claude-opus-4-7"
});
if (result.subtype === "success") {
  console.log(result.result);
}
```

Version 0.3.142 removed this function, together with `unstable_v2_createSession`, `unstable_v2_resumeSession`, and the `SDKSession` and `SDKSessionOptions` types. V2 is unsupported, so the script moves to `query()`, also called the V1 interface:

```typescript
import { query } from "@anthropic-ai/claude-agent-sdk";

const q = query({
  prompt: "What is 2 + 2?",
  options: { model: "claude-opus-4-7" }
});

for await (const msg of q) {
  if (msg.type === "result" && msg.subtype === "success") {
    console.log(msg.result);
  }
}
```

Three things changed. The question became the `prompt` property of a single argument object, and the model moved under `options`. The code now iterates over messages with `for await` rather than awaiting one value. Finally, the success check gained a second condition, `msg.type === "result"`, which selects the result message before `msg.result` is read.

To print readable text from assistant messages rather than the result message, replace the loop body. Keep messages whose type is `"assistant"`, keep their text blocks, and join them:

```typescript
if (msg.type === "assistant") {
  const text = msg.message.content
    .filter((block) => block.type === "text")
    .map((block) => block.text)
    .join("");
  console.log(text);
}
```

The same extraction worked on messages from `session.stream()` in V2 sessions.